On her first day at a legal-tech startup, Noor is given an API key and asked to check which memory stores the team's Claude integration has. She has no project set up yet and just wants a quick look from her terminal.

One curl command against the Claude API's beta List Memory Stores endpoint does it. With her key in the environment variable `ANTHROPIC_API_KEY`, she runs:

```bash
curl https://api.anthropic.com/v1/memory_stores \
    -H 'anthropic-version: 2026-10-21' \
    -H 'anthropic-beta: agent-memory-2026-07-22' \
    -H "Authorization: Bearer $ANTHROPIC_API_KEY"
```

The command is a GET request to `api.anthropic.com` with three headers: the API version, the beta name, and the key as a bearer token. Because she passes no query parameters, the defaults apply, and she receives the first page of up to 20 stores, newest first, with archived stores excluded.